**Knowing whether a mod's environment change took effect**

Greta's mod, an extension for Claude Code, sets an environment variable before her team's tooling runs. Now and then the tooling behaves as if the variable were missing, and she wants the mod to report whether the write was made and, if not, why.

The result of `$.env.set` carries that answer. Claude Code 2.1.301, released October 15, 2026, changed the call to resolve with one of two shapes:

```
{}         // the variable was set or unset
{ deny }   // the write was not made; deny says why
```

Greta waits for the call to resolve and checks the result for `deny`. If it is present, her mod shows that reason to the user. An empty object tells her the variable has been set, or unset if that was the request.